**Q: If I pick an older Claude model for my Managed Agents session, do outcomes come out of beta? I assumed only the newest models had the beta label.**

The model you pick doesn't change the label. Outcomes in Claude Managed Agents are in beta on every model, so an older one such as `claude-sonnet-4-6` has the same beta status for this feature as a newer one such as `claude-opus-5-6`.

An outcome tells a session what the finished result should look like and how to measure its quality. The agent iterates toward that target while a grader, which works in a separate context window, checks the artifact against a markdown rubric. Whichever Managed Agents model runs the session, plan on outcomes being a beta feature that needs the `managed-agents-2026-04-01` header.